An escape-room company plans to move its game-master agent to a Claude model released after its server version. The agent's sessions use system-level messages, and the developer assumes those will carry over. He also wonders whether the answer differs between his Microsoft Foundry server and a test server on the Claude API.

It doesn't differ. On self-hosted Claude Managed Agents, `system.message` events are off by default for any model newer than the server's release, under every `inference.provider` value: `anthropic`, `bedrock`, `vertex`, `foundry` and `gateway`. That includes the providers that usually find a newer model without configuration.

The related setting is `system_message_supported`, part of model entries in the server's settings. He should review it before turning the events on. If he adds a model entry, he also sets `effort_default`, and he restarts the servers after any setting changes.